Thinking between tool calls, known as interleaved thinking, reaches a Claude API request by one of two routes. One route is explicit: requests using the legacy manual extended thinking mode (`type: "enabled"`) add the beta header `interleaved-thinking-2025-05-14`. On the other route, interleaving is automatic and comes with the mode itself. That mode is adaptive thinking, selected with this value of the `thinking` parameter:

```json
{"type": "adaptive"}
```